Pulling every retrievable file out of a Claude Managed Agents (beta) session happens in two steps: learn which files exist, then fetch them one at a time. Between the steps comes a filter, because requesting a file with `Downloadable` set to false ends in a 400 error. In the Anthropic Go SDK the enumeration goes through the beta namespace, `client.Beta.Files.ListAutoPaging`, while the fetch is `client.Files.Download(ctx, f.ID, anthropic.FileDownloadParams{})`, without `Beta` in its path.

```go
files := client.Beta.Files.ListAutoPaging(ctx, anthropic.BetaFileListParams{
    ScopeID: anthropic.String(session.ID),
    Betas:   []anthropic.AnthropicBeta{anthropic.AnthropicBetaManagedAgents2026_04_01},
})
var ids []string
for files.Next() {
    if f := files.Current(); f.Downloadable {
        ids = append(ids, f.ID) // pass each to client.Files.Download
    }
}
if err := files.Err(); err != nil {
    panic(err)
}
```